The marketing coordinator at a chain of bakeries wants the slide decks she asks Claude for to use the company's colors and typeface and carry its logo. Her next deck is due to franchise owners and needs to look like it came from her company.

In Claude Desktop on third-party (3P), where Design and Slides are generally available for making designs and decks, she can give Claude a design system. A design system is a folder holding a brand's colors, type, logos, and rules. Its purpose is to make the designs and decks Claude produces follow the brand. She gathers the bakery's palette, typefaces, logo files, and usage rules into such a folder and adds it herself under Settings > Design systems, then asks Claude for the franchise deck.